**Three tool requests, one reply message**

Imagine a Claude API response that carries three `tool_use` blocks, meaning three separate requests to run tools. How many messages go back with the output? One user message does, and its content holds all three outputs side by side. None of the requests is skipped. To keep the outputs matched to their calls, each one is written as a `tool_result` block whose `tool_use_id` equals the `id` of the particular `tool_use` block it answers.